Cost, quality, and latency were the three factors balanced when one home care AI company compared Claude Sonnet 4.5 with Claude Opus 4.5. Sonnet gave the best balance of the three for the majority of the company's workflows, Anthropic's customer case study reports. The company that ran this evaluation was Zingage, which builds an AI agent platform automating back-office operations for home-based care agencies.